Suppose a developer pushes a plugin change directly to the default branch of a GitHub repository, and the Claude organization plugin marketplace (Team or Enterprise) doesn't update even though automatic sync is on. Direct pushes trigger a sync only after the repository's webhook exists, and the sign that it's missing is a "Configure webhook" option still showing on the marketplace. Merged pull requests into the default branch trigger automatic sync regardless of any version bump. If the change went to a different branch, no sync is triggered at all.